MCP tool rules in the Enterprise Admin Console are the same ones that Claude Desktop uses, and any rule keeps its server out of the Claude for Microsoft 365 add-in. Removing a rule to bring the server back has a side effect: a tool that was set to "blocked" can then run in Claude Desktop and in the add-in. An admin who needs the tool to stay blocked keeps the rule and accepts that the add-in won't have that server.